Chain-of-thought prompting asks Claude to think out loud before it makes a classification decision. In the Claude Cookbook guide "Classification with Claude" (May 19, 2024), a Python notebook configured for `claude-haiku-5-5`, it was added to an insurance ticket classifier that already used RAG, meaning retrieved similar tickets supplied as examples. The addition resolved most of the edge cases that had challenged the simple and RAG-only approaches, and accuracy on 68 test tickets rose from 94% to 97%. The guide's explanation is that explicitly reasoning through each decision helps Claude distinguish between ambiguous cases.